**Update Bundle Domain (Claude Tag)**

Update Bundle Domain is the beta Claude API endpoint that changes an existing Claude Tag Bundle Domain, an entry by which a Bundle allows or blocks requests.

```
POST /v1/organizations/claude_tag/bundles/{bundle_id}/domains/{domain_id}
```

The Bundle Domain keeps its identifier through the change. Any field left out of the request is unchanged, and this also holds inside `match`, which describes the requests covered. One rule adds required fields: a change of `action` (allow or block) must also send `ports`, `methods` and `path_patterns`.